**How long a deprecated MCP feature lasts**

Elena manages the roadmap for an accounting-software team. An engineer reports that one protocol feature they use is scheduled to go away, and she has to decide whether the replacement work belongs in this quarter or next year.

The Model Context Protocol (MCP) sets a minimum window in its feature lifecycle and deprecation policy. A feature marked Deprecated, meaning still specified but scheduled for removal, remains in the specification for at least twelve months before it becomes eligible for removal. The policy has an expedited-removal exception, under which the minimum is ninety days. After the window passes, the feature may be Removed in a future revision.

Elena should first establish whether the exception applies, because that separates a ninety-day floor from a twelve-month one. Both figures are minimums, and eligibility does not fix a removal date.